**When a passing remark doesn't last**

Midway through a long Slack thread, a data engineer named Sam mentioned which repository changes belong in and that linting comes first. A week later, in a new request, Claude showed no sign of either rule.

Claude Tag decides what to save to memory, so it may not keep something said in passing. To make an instruction permanent, say so explicitly in the channel:

```text
@Claude remember for this channel: changes go to acme/data-pipeline, never acme/website, and run the lint check before opening any pull request.
```

This request names the repository to use, the one to avoid and the check to run, and Claude saves it as an instruction for the channel. Claude reads channel notes while working in that channel. Sam should keep such entries short, because long entries crowd out everything else.